**Q: Log says `"thinking.type.disabled" is not supported for this model`. Model is Claude Opus 5.5. What now?**

Remove the `thinking` parameter from the request. Claude Opus 5.5, Claude Opus 5.6 and Claude Sonnet 5.6 all return that 400 when they receive `thinking: {type: "disabled"}` or `budget_tokens`, so check your request for both.

On these three models you control how deeply the model thinks with `output_config.effort`. Its default is `medium`, which is what applies if you send no effort value. A Claude API request that asks for more depth looks like this:

```json
{
  "model": "claude-opus-5-5",
  "max_tokens": 1024,
  "output_config": {"effort": "high"},
  "messages": [{"role": "user", "content": "Review this plan."}]
}
```